**When my `except` block fires on a Claude API call, that's the very first failure, right? I've been counting each exception as exactly one failed attempt.**

Not necessarily. The Claude API SDKs have their own retries, and an error is handed to your code only once those retries, if there were any, have failed. An exception such as Python's `anthropic.RateLimitError` can therefore arrive after the SDK has already tried the request again, so one exception doesn't always equal one attempt. Keep that in mind if you add retry logic of your own in the handler. Streaming works differently once it is under way: when an error arrives as an error event after the stream has started, the SDK doesn't retry the request.